**Q: How do I filter Claude API telemetry destinations by workspace? Any limit on how many?**

Send workspace IDs, which look like `wrkspc_...`, in the optional `workspace_ids[]` query parameter of `GET /v1/organizations/telemetry_destinations`, the List Telemetry Destinations endpoint. One request can carry at most 100 IDs.

A destination is returned if it covers at least one of the workspaces you send; it doesn't need to cover all of them. With two IDs, you get the destinations that cover the first workspace, the second, or both.

```bash
curl -G https://api.anthropic.com/v1/organizations/telemetry_destinations \
    --data-urlencode "workspace_ids[]=$WORKSPACE_ID" \
    -H 'anthropic-version: 2026-10-21' \
    -H "Authorization: Bearer $ANTHROPIC_API_KEY"
```

An ID that doesn't belong to one of your organization's workspaces matches no destination.